A graduate student has just cloned some sample code onto a laptop that has no API credentials and no sandbox runtime installed. He wants to know whether he can check anything before setting those up.

In the `openshell-policy/` demo of Anthropic's `claude-quickstarts` repository (under `managed-agents/self-hosted-sandboxes/`), he can run the unit tests. From `openshell-policy/`:

```
make dev && make test
```

These two targets build a venv with the demo's `agentpolicy` tool and the generated gRPC client, and run the unit tests. The tests need no API access and no NVIDIA OpenShell installation. They still exercise the real `../openshell/on-work.sh` script, running it against a stub `openshell` command. When `openshell-prover`, the prover that comes with OpenShell, is on PATH, `tests/test_real_prover.py` runs as well.